**I put `forceLoginOrgUUID` in our repo's `.claude/settings.json`, so only accounts from our company's org can log in to Claude Code now, right?**

No. Claude Code accepts `forceLoginOrgUUID` in any settings file, but it enforces the key only when it comes from a managed source, the settings your organization deploys. A project file like `.claude/settings.json` isn't managed, so Claude Code never checks which organization a login belongs to. A single UUID there merely pre-selects that organization while the person logs in.

To require that claude.ai account logins belong to an Anthropic organization you list, move the key to a managed source, for example `managed-settings.json`:

```json
{
  "forceLoginOrgUUID": "xxxxxxxx-xxxx-xxxx-xxxx-xxxxxxxxxxxx"
}
```